**A connector's page in Claude**

Each connector you add to Claude has its own page, which holds everything about that link to an outside app or service. To open it, go to your connectors at claude.ai/customize/connectors/yours and select the connector. Three management actions are available from the page: setting tool permissions, disconnecting the connector to sign Claude out of the service, and removing the connector from your account.